Tomás is a freelance marketer who handles outreach for several small clients. On Monday mornings he has three chores: adjust his running campaigns, look for new people to contact, and check how last week went. He would like to do these by typing ordinary sentences.

He uses lemlist for this work, and the lemlist plugin in the Claude marketplace is described as covering all three chores. Its listing on claude.com says: "Manage lemlist campaigns, search leads, analyze performance - all through natural conversation." By the listing's own account, then, campaign management, lead search and performance analysis are each done by conversing in natural language.

Tomás can add the plugin from https://claude.com/marketplace/plugins/lemlist, using the "Add to Claude" option on that page.